Seven Claude Opus versions have beta thinking titles on the `bedrock-runtime` endpoint of Amazon Bedrock: Opus 5.6, 5.5, 5, 4.8, 4.7, 4.6 and 4.5. Thinking titles are one-line progress notes that the Messages API streams during reasoning. The two oldest versions, Claude Opus 4.6 and Claude Opus 4.5, might reject the `thinking-display-titles-2026-12-01` header with a 400 error on this endpoint. When that happens, the request should omit the header and use another display value.